Voice dictation, transcription, voice mode, and read-aloud work in Claude Code (local mode) and Cowork (local mode) when a Claude Enterprise organization has applied the HIPAA configuration, the setting that brings sessions on a member's own computer under Anthropic's Business Associate Agreement (BAA). Scheduled tasks in Cowork and the Code tab of Claude Desktop, which run on the member's computer, have the same status. Each of these is marked Available, so no Owner has to switch it on separately, and each is covered under the BAA, so members may use it with protected health information (PHI).